One wallet on Arbitrum needs different handling from the rest, and a fund administrator using TRES Finance wants to change it without touching other wallets or the values already saved.

The TRES MCP GraphQL API writes platform settings through the `setPlatformSettings` mutation. It uses patch semantics: only the included fields are merged and existing values are preserved. `platform`, the target blockchain or exchange, is required. `internalAccountId` is optional and scopes the change to one wallet; leaving it out makes the change platform-wide. The tres-settings-management skill of the TRES Finance plugin for Claude Code shows:

```graphql
mutation {
  setPlatformSettings(
    platform: ARBITRUM
    internalAccountId: 714128    # omit for platform-wide
    commitStrategy: FULL
    minLastSyncedAt: "2025-01-01T00:00:00+00:00"
  ) {
    settingsId
    platformSettings {
      commitStrategy
      minLastSyncedAt
    }
  }
}
```

To see every available argument, she can run `introspect("setPlatformSettings")`.